**Tool runner (SDK)**

The tool runner is a feature of Anthropic's SDK that handles tool execution automatically for applications built on the Claude Messages API. It manages the loop driven by the `tool_use` stop reason, which signals that Claude is calling a tool, and it also takes care of formatting results and retrying. For most use cases it is the simpler choice and needs much less code than a hand-written loop. It does not support async tools.